# Briefing: Login, AWS Credentials and Telemetry in Claude Code 1.0

**Purpose.** This briefing summarizes the changes to authentication, platform support and telemetry that Claude Code made between versions 1.0.28 and 1.0.53.

**Login.** Version 1.0.32 added a setting named `forceLoginMethod`, which bypasses the login selection screen. One capability was withdrawn in 1.0.37: the `Proxy-Authorization` header could no longer be set through `ANTHROPIC_AUTH_TOKEN` or `apiKeyHelper`.

**AWS.** Bedrock API keys became usable in 1.0.51, supplied through the environment variable `AWS_BEARER_TOKEN_BEDROCK`. Two helper script settings for refreshing AWS tokens followed in 1.0.53, and they serve different cases:

- `awsAuthRefresh` is for foreground operations like `aws sso login`.
- `awsCredentialExport` is for background operation with an STS-like response.

**Platform.** Native Windows support arrived in 1.0.51, the same release as the Bedrock key variable. It requires Git for Windows.

**Telemetry.** Claude Code's OpenTelemetry (OTEL) logging grew in three steps. The attributes `terminal.type` and `language` were added in 1.0.28, and an Active Time metric was added in 1.0.39. In 1.0.51 the OTEL resource began to include `os.type`, `os.version`, `host.arch` and `wsl.version`. The `wsl.version` value appears only when Claude Code is running on Windows Subsystem for Linux.

**Versions to note.** Version 1.0.51 brought native Windows, Bedrock API keys and the operating system fields together, while the two AWS refresh helpers did not exist until 1.0.53.